**Tool confirmations are sent one per request**

A confirmation is the client's response to a tool call that is waiting for approval. In Claude Managed Agents on Amazon Bedrock (beta), each confirmation goes in its own request. A client that has three confirmations to deliver therefore makes three requests and doesn't combine them into one. The session waits with no time limit until the client responds to the confirmation request or interrupts the session.